Felix maintains an evaluation script that sends Messages requests to the Claude API with his Claude Console key. Out of convenience, he has Claude run it inside Claude Code cloud sessions, and now it returns HTTP 403.

Starting the week of December 14, 2026, Anthropic-hosted sessions with **None** or **Limited** network access block some calls made with another organization's credential. Console keys fall into that group because sessions run in the claude.ai organization. To keep using the key, Felix runs the program on his own machine, in CI, or on his servers. He picks CI, then removes the key from the places sessions read it.

For a program that has to run in the session, the alternative is to allow API keys from other organizations on the plan's **Capabilities** page. If that page doesn't offer it, or calls still fail, the program runs outside the session.